Two bands use the same setlist-planning agent, and to save on hardware the developer serves both of their sessions from one machine with one disk. He wonders whether the platform keeps one band's saved song notes away from the other band's session.

With self-hosted sandboxes for Claude Managed Agents (beta), that separation is his to build. A session that attaches a memory store, which Anthropic hosts, gets a working copy under `/mnt/memory/` in the sandbox while the worker process serves it. Anthropic handles multitenant isolation for the parts that it runs, but this path sits on his infrastructure. The permissions on `/mnt/memory/` and the isolation between sessions that share a filesystem are both the developer's responsibility, so he has to configure them before the two sessions run side by side.